A default limit of 20-50 items is typical for an MCP tool that lists resources, and the `limit` parameter must always be honored. Such a tool should page through results by `offset` or by cursor and should never load the full result set into memory, a point of special importance for large datasets. Its responses should carry pagination metadata: `has_more`, `total_count`, and `next_offset` or `next_cursor`. These are the pagination rules of `mcp_best_practices.md` in the mcp-builder skill of Anthropic's anthropics/skills repository.